**Permissions worksheet for a project tag integration**

Fill this in before requesting an Enterprise Admin API key for project tags, the key-and-value labels that Claude Enterprise organizations place on claude.ai projects. The API is in beta.

**Which projects will the key touch?** More than a person could. With the project tag endpoints, the key reads and sets tags on private projects as well. Write down who will hold it.

**Can the key discover projects through these endpoints?** No, they have no call that lists projects, and the integration must supply each ID. For a project in the new projects experience, the `chan_` ID can be copied from its claude.ai URL. For a classic project, the URL shows a different identifier from the `claude_proj_` ID that requests need.

**Does the job only look, or does it also change things?** `GET` requests need `read:project_tags`, and `POST` requests need `write:project_tags`. Scopes can't be added to a key afterward. A look-only job in the Python SDK passes nothing but the project ID:

```python
client = anthropic.Anthropic()

project_tags = client.beta.organization.apps.projects.tags.retrieve(
    "claude_proj_01KGp4eZNug9ri4kE35RSppq"
)
print(project_tags.tags)
```

The reply has the `project_tags` form that an update also returns, and an untagged project yields `{}`. Use the call to inspect a project ahead of a change or to verify one afterward.

**Is a key needed just to load many values?** Not necessarily. An organization owner can import a CSV file from the tags page (`https://claude.ai/admin-settings/tags`) and avoid sending a request for each value.

**Who will see the imported values?** Every member of the organization. Read through the file first and take out anything sensitive.